**"Am I allowed to use it for this?"**

A junior recruiter wants Claude's help rewriting job adverts. Her agency gave her a login on its Team plan, but nobody mentioned any house rules. She has been guessing from what coworkers seem to do.

Guessing is unnecessary. An organization on Claude for Work, which means the Team or Enterprise plan, may have its own internal policies on how the plan is used. Not every organization has them, and they come from the employer rather than from Anthropic.

The person to ask for guidance is the agency's Primary Owner, whom the organization designates to manage members' Work accounts and associated data. The recruiter can describe the job-advert task to the Primary Owner and ask whether the agency has an internal policy on Claude for Work usage that covers it.